# Fast mode costs and exclusions: questions from a budget owner

Fast mode is a Claude setting, requested with `speed: "fast"` on a Messages API request, that delivers up to 2.5x higher output tokens per second at premium pricing.

**What does each model cost at fast speed?**

| Model | Input per million tokens | Output per million tokens |
| --- | --- | --- |
| Claude Fable 5.2 | $16 USD | $80 USD |
| Claude Mythos 5.2 | $16 USD | $80 USD |
| Claude Opus 5.6 | $8 USD | $40 USD |
| Claude Opus 5.5 | $8 USD | $40 USD |
| Claude Opus 5 (research preview) | $10 USD | $50 USD |

**Do those figures hold on every Google Cloud offering?**
They do not. On Claude Models on Google Cloud (Google managed), Google Cloud sets the fast mode prices.

**Are very long prompts priced differently?**
The fast mode price is a multiplier on standard rates, and it covers the full context window. Requests above 200k input tokens are included.

**Can anything else change the bill?**
Two things can. Prompt caching multipliers and the data residency multiplier are both applied on top of the fast mode prices.

**Can we send fast requests through the Batch API?**
No. The Batch API does not offer fast mode.

**What about our Priority Tier commitment?**
Fast mode cannot be used with a Priority Tier commitment either.

**Where do we see what the whole company spends on fast mode?**
Use the Usage and Cost Analytics API, which tracks fast mode usage and costs across an organization.